**Client-side trimming and summarizing of older turns**

Trimming, collapsing, or summarizing older turns while leaving the latest turns as they were is a pattern that fails the prefix check on Claude models with preserved thinking, such as Claude Mythos 5.1. The check compares what precedes each returned thinking block, and the kept turns' thinking now follows messages that have changed. Two fixes exist, and either one works for this pattern: let the API write the summary, or remove the thinking from the turns that were kept.